Step-by-step procedures are written in the freeform breakout of Anthropic's Agent SDK workshop as an array of strings under a `steps` field. The surrounding object adds a title, a summary and an ID that begins with `RB-`:

```json
[{"id": "RB-...", "title": "...", "summary": "...", "steps": ["...", "..."]}]
```

These objects are runbooks. They are stored in `02-breakouts/freeform/data` as `runbooks.json`, one of the three files used by the `ops` tool category.